A bug report lands on Andre's desk at a travel booking firm. It names one particular revision of a saved Bedrock agent note by its ID, and he wants to load exactly that revision from a Go debugging script.

The Anthropic Go SDK calls this a memory version: a version of a memory, which is an entry in a Bedrock memory store. The beta method `client.Beta.Bedrock.MemoryStores.MemoryVersions.Get` retrieves one:

```go
// params is an anthropic.BetaBedrockMemoryStoreMemoryVersionGetParams
version, err := client.Beta.Bedrock.MemoryStores.MemoryVersions.Get(ctx, memoryVersionID, params)
```

The string argument is the version's ID, so Andre passes the ID from the report, not a memory ID or a store ID. The method issues `GET /v1/memory_stores/{memory_store_id}/memory_versions/{memory_version_id}` and returns `(*anthropic.BetaManagedAgentsBedrockMemoryVersion, error)`.